**Fallback alerting (On-Call Kit)**

Fallback alerting, in the ONCALL.md policy of Anthropic's On-Call Kit, applies when a page-severity finding cannot page because no pager is bound or the page call fails. The policy has Claude do one of three things instead: @-mention the escalation group in the channel, post to an always-watched channel, or hold the finding for the morning log. The option is chosen in the setup Interview and "never improvised mid-incident." The template warns that Slack @-mentions don't penetrate Do-Not-Disturb, which makes an @-mention fallback business-hours-grade coverage.